Mei inherited an integration that adds a special flag to its Claude requests so that very long prompts go through. She is unsure whether removing it will break large requests, or whether keeping it will cause trouble after Anthropic's update.

Both choices are safe on Claude Opus 4.6 and Claude Sonnet 4.6. The flag is the beta header for long context. When the 1M-token context window became generally available for those two models, Anthropic said no beta header is required and that requests over 200K tokens work automatically. If a developer is already sending the beta header, it is ignored, so no code changes are required.

Mei can leave the existing code as it is and remove the header whenever convenient. For new code that calls Opus 4.6 or Sonnet 4.6, she sends the long request without the header.